**Product spec: an internal operator panel for Claude Managed Agents (beta)**

**Goal.** Operators need a prepared way to limit and stop agents. Anthropic's guidance recommends setting a budget at each session's creation and deciding beforehand how to stop an agent. The panel exposes the relevant controls: session and deployment budgets, the `user.interrupt` event, session archive and delete, deployment pause and archive, and vault or credential archive and delete.

**Budget screen.** Offer "change cap" and "remove cap" only for sessions created with a budget, since one cannot be added later. "Remove cap" needs a confirmation dialog stating that no new cap can be set on that session afterward.

**Stop wizard.** Present the steps in this order:
1. Send `user.interrupt` by itself.
2. For a scheduled agent, pause the deployment, or archive it to end the schedule permanently.
3. Prompt the operator to rotate a possibly exposed key at the issuing service.
4. If workflow runs are open, send a `user.message` asking the agent to stop them.
5. Wait for `idle`.
6. Enable archive and delete only now, because a running session allows neither.

**Status text after an interrupt.** Explain that the model response has stopped, that a running tool call can finish first, and that earlier actions and sent data are not undone. The session goes `idle` and resumes on the next message, unless a workflow run keeps it `running`. An interrupt ends no such run.

**Network requirement.** If the organization uses IP allowlisting (beta), list the panel's outbound addresses, or its interrupts will be rejected and the session will keep running. Also list servers that send tool results or approvals (waiting sessions otherwise stay paused) and self-hosted sandbox workers with the sandboxes they launch (sessions can otherwise stay queued or stop progressing).